**Getting rules to apply in a sibling git worktree with Claude Code**

When you want rules with a `paths` field to load for files that live in a sibling git worktree, the Claude Code session should be in that worktree. These path-scoped rules match their glob patterns relative to a base directory, which is the folder containing `.claude` for project rules and the session's primary working directory for user-level rules. Launch Claude Code inside the sibling worktree, or, if a session is already running, relocate it there with `/cd`.